OpenRush is a plugin listed in the Claude marketplace on claude.com. Its listing describes it as offering SEO (search engine optimization) and competitor analysis with live search data. Four areas of work are named in that description: keyword research, rank tracking, gap analysis and site audits. The page carries an "Add to Claude" link for the plugin.